`inference_data_privacy` is an object within the `BetaWorkspace` returned by Archive Workspace, an endpoint of the Claude API's beta organization API. The example response shows three nested objects in it, each with a `type`: `human_review` is `"disabled"`, while `safeguards_storage` and `transcripts_storage` are both `"internal"`.

```json
"inference_data_privacy": {
  "human_review": {
    "type": "disabled"
  },
  "safeguards_storage": {
    "type": "internal"
  },
  "transcripts_storage": {
    "type": "internal"
  }
}
```